**Q: What happens to people's open sessions when a self-hosted Claude Code runner hits its `--retire-at` time? Do they have to start over?**

They don't. `--retire-at` sets the moment, in epoch seconds, when a runner in a Claude Code self-hosted environment (public beta on Team and Enterprise plans, off by default) begins winding down. Three things follow:

1. The runner stops taking new work.
2. It releases each active session through the same release path that the `--release-idle-session-min` flag uses, so the session resumes on a fresh runner when the user sends their next message.
3. It exits 0 once all its sessions are released.

The exception is a turn still running when the host is killed, which is lost.